# Questions and answers: hard calls in the privilege-log-review skill

These answers describe the instructions that the privilege-log-review skill, in the litigation-legal plugin of Anthropic's claude-for-legal repository, gives Claude for a first-pass privilege log review.

**What happens when a call is close?**
The skill's "three-state rule" bars Claude from silently concluding that a subjective threshold is unmet. Where dominant purpose is unclear, litigation contemplation is borderline, content mixes legal and business matters, or a third party's presence is ambiguous, the designation stays on and a ⚠️ flag goes to the attorney.

**Is all work product treated alike?**
No. The skill notes that courts typically distinguish opinion work product, which has stronger protection, from fact work product. A waiver of the fact kind does not automatically waive the opinion kind.

**Are emails with in-house counsel privileged in an EU competition case?**
According to the skill, they are not. It cites *Akzo Nobel Chemicals v. Commission* (C-550/07 P), where the CJEU held that privilege applies only to communications with independent external lawyers. That governs EU competition (DG COMP) proceedings, and the skill adds that in-house counsel documents are compellable if the matter involves EU competition or state aid.

**What about German in-house lawyers?**
The skill describes the Syndikusanwalt as having a hybrid status. Privilege turns on the capacity in which the lawyer was acting and on whether the communication falls in the "advocate" or the "employee" role, and post-2016 registration rules changed the analysis.

**And France or Belgium?**
There, and in some other EU countries, the skill warns that in-house lawyers may not be bar members and that their communications may carry no privilege at all.